Counted by provider, the Messages API's seven supported platforms split three, two, one and one. AWS accounts for three: Amazon Bedrock, Amazon Bedrock (bedrock-runtime) and Claude Platform on AWS. Google Cloud accounts for two, the Anthropic managed and Google managed versions of Claude Models on Google Cloud. Microsoft Foundry is the sixth platform, and the Claude API itself is the seventh. The Messages API gives direct prompting access to Claude, with all models available on each platform.